# Constructing Amazon Bedrock clients for Claude in C#, Go and Java

Anthropic's C#, Go and Java SDKs each reach Claude on Amazon Bedrock's `bedrock-runtime` endpoint, and each attaches Bedrock support in its own way. All three examples call Claude Opus 4.6. Models numbered 4.6 or lower don't support API version `2026-10-21` on Bedrock, which the latest SDK sends by default, so use an SDK version from before that default.

C# has a dedicated client type in the `Anthropic.Bedrock` namespace. The example throws when the credentials helper returns null.

```csharp
using Anthropic.Bedrock;
using Anthropic.Models.Messages;

AnthropicBedrockClient client = new(
    await AnthropicBedrockCredentialsHelper.FromEnv()
    ?? throw new InvalidOperationException("AWS credentials not configured.")
);

var response = await client.Messages.Create(new MessageCreateParams
{
    Model = "global.anthropic.claude-opus-4-6-v1",
    MaxTokens = 256,
    Messages = [new() { Role = Role.User, Content = "Hello, world" }],
});
```

Go passes an option to `anthropic.NewClient`. Import `github.com/anthropics/anthropic-sdk-go` and `github.com/anthropics/anthropic-sdk-go/bedrock`.

```go
client := anthropic.NewClient(
	bedrock.WithLoadDefaultConfig(context.Background()),
)

message, err := client.Messages.New(context.Background(), anthropic.MessageNewParams{
	Model:     "global.anthropic.claude-opus-4-6-v1",
	MaxTokens: 256,
	Messages: []anthropic.MessageParam{
		anthropic.NewUserMessage(anthropic.NewTextBlock("Hello, world")),
	},
})
```

Java sets a backend, `com.anthropic.bedrock.backends.BedrockBackend`, on the client builder.

```java
AnthropicClient client = AnthropicOkHttpClient.builder()
    .backend(BedrockBackend.fromEnv())
    .build();

Message message = client.messages().create(
    MessageCreateParams.builder()
        .model("global.anthropic.claude-opus-4-6-v1")
        .maxTokens(256)
        .addUserMessage("Hello, world")
        .build()
);
```

The Go option and the Java backend both draw on the default AWS credential provider chain, so neither snippet contains keys.